**Which directory, which values file, which name?**

Three details are left implicit in most Claude Enterprise MCP tunnel repair commands. For Docker Compose, the working directory is the deployment directory of the install. For Helm, the values file is `values.yaml`. A step can override these by saying so. The third detail is the name. If a tunnel was installed as, for example, `sales-tunnel`, every step and command for it uses `sales-tunnel`, even on pages reached through links, in place of the default `mcp-tunnel`.